What happens to a Claude Workload Identity Federation setup when GitHub rotates the keys that sign Actions identity tokens? Anthropic refreshes them automatically, provided the federation issuer was registered with the `jwks` value below. GitHub makes both its OIDC discovery document and its key set (JWKS) public, which is why this is the right choice for GitHub Actions.

```json
{
  "name": "github-actions",
  "issuer_url": "https://token.actions.githubusercontent.com",
  "jwks": { "type": "discovery" }
}
```

The setting is known as discovery mode.